Waiting for the echo of an interrupt can leave a Claude Managed Agents client stuck if the session is paused at its budget. In that state the interrupt is accepted and ignored, and no copy of it ever reaches the stream. Outside that exception, a sent interrupt or message is reported in two stages under one event: once while queued behind earlier events, and once after the agent has processed it. The stages differ in `processed_at`, which is `null` and then a timestamp for `user.message` and `user.interrupt`.